The `toolPolicy` rule for `get_message` on a managed Gmail MCP server covers more than that one tool: Claude Desktop applies it to attachment downloads too. `toolPolicy` holds the administrator's per-tool rules. If `download_gmail_attachment`, the tool that Claude Desktop adds for opening and saving attachments, has its own rule, the download follows whichever of the two rules is stricter. This holds for Claude Desktop 19.56994.0 or later on third-party inference.